A marketing coordinator hears that she could plan campaigns and update her company's Salesforce records from Claude, and she wants to start this week. She is an ordinary member of her company's Claude organization and isn't sure whether she can switch it on herself.

Setting up the Salesforce in Claude plugin starts with someone else: an owner of the Claude organization. The owner adds two things in order, the Salesforce connector first and the plugin second. Each user then signs in with their own Salesforce account, so the coordinator uses her personal Salesforce login and her teammates use theirs. Her practical next step is to ask an organization owner to add the connector and then the plugin. The plugin is generally available on Claude Team and Enterprise plans.